The web admin panel of the Agent Battle event server (anthropics/cwc-workshops) is at `<EVENT_URL>/admin`, and the presenter signs in with `ADMIN_KEY`, the facilitator key. Open window is pressed at GO, since scores count only while the window is open. Close window freezes the board for the prize ceremony, and Reset board clears it between cohorts or sessions. Download backup comes before anything risky, with Restore available if needed. A live Connected bots table shows who is actually up. Nothing during an event requires shell access or a redeploy.